With a Go toolchain already on her machine for a parcel-locker service, Zanele would sooner compile a terminal client for Claude herself than run a downloaded script or add a package manager.

The `ant` CLI for Claude Platform can be installed from source with `go install`. This route requires Go 1.26.11 or later, so she confirms her version first and then runs:

```bash
go install github.com/anthropics/anthropic-cli/v2/cmd/ant@latest
```

The command places the `ant` binary in `$(go env GOPATH)/bin`. Her shell finds the program only when that directory is on `PATH`, the list of directories searched for commands. If it isn't there already, she adds it:

```bash
export PATH="$PATH:$(go env GOPATH)/bin"
```

Now `ant auth login` signs her in through the browser, and `ant messages create` sends a request to the Claude API. Anyone on her team with an older Go release has to upgrade or use the curl or Homebrew installer.